Step Independence is a design principle of the clinical-trial-protocol-skill in the anthropics/life-sciences repository. It applies to every subskill, meaning the markdown instruction file behind each workflow step. A subskill is designed to read only from waypoint files, the skill's saved data, and not from conversation history. It is also designed to produce complete output in a single execution, to avoid depending on conversation context from previous steps, and to be runnable standalone.